**Won't the Claude API just ignore `display: "updates"` if I leave off the beta?**

*I figured it would fall back to the default and I'd add the flag later.*

No fallback happens. A request with thinking `display: "updates"` and no `thinking-display-updates-2026-08-18` beta is rejected with a 400 `invalid_request_error`. That is the very error you get for a `display` value the API doesn't recognize, so a missing beta looks like a misspelled value.

`"updates"` is the beta setting that returns the text of progress updates, the notes that supported models such as Claude Opus 5.5 and Claude Sonnet 5.6 write between tool calls. Ship the value and the beta together. On Amazon Bedrock's bedrock-runtime, the beta belongs in the request body's `anthropic_beta` array.